**I just started using Claude Code, and my team already runs Sourcegraph. How does the Sourcegraph plugin hook up to it, and what would I actually get access to?**

The Sourcegraph plugin for Claude Code connects to your own Sourcegraph instance via MCP, so your team's instance is what it talks to. Through that connection you get semantic search, keyword/regex search, commit and diff history, symbol navigation, reference tracing and Sourcegraph's Deep Search. All of these are available from the terminal, so you can look up code, follow a symbol or read its history without leaving your Claude Code session.